A growth manager at a meal-kit company has dozens of Meta ads running across several campaigns. Results have slipped this month, and he suspects that a few once-reliable ads have worn out. He needs to know which ones still perform, which are fading, and the reason.

Motion Creative Analytics, a plugin in the Claude marketplace, is described by Motion as built for this kind of review. It connects Claude to Meta ad data and, per the listing, analyzes creative performance across campaigns. Motion names three outcomes: surfacing top performers, spotting declining creatives (ads whose results are dropping), and understanding "what's working and why." Because the analysis spans campaigns, the manager can compare ads from different campaigns. He starts with the "Add to Claude" button at claude.com/marketplace/plugins/motion; among the plugin's tools are `get_creative_insights` and `get_creative_summary`.